The `checkout` value of a `github_repository` resource decides which revision supplies repository skills to a Claude Managed Agents (beta) session. Repository skills are the ones stored under `.claude/skills` at the root of the mounted GitHub repository. When `checkout` names a branch or a commit, the skills come from that state as checked out at session start. When it names neither, the repository's default branch is used. Later pushes do not reach the running session, and the mechanism exists only on cloud sandboxes.